To learn how many sessions your Claude Code self-hosted runners have launched, and from where, look at the lifetime count of spawned session child processes. Runners are the processes that execute cloud sessions on your machines, part of a public beta for Team and Enterprise plans. The `client_platform` label splits the count by origin, for example `claude_code_cli`, `desktop_app`, `android`, `ios` or `web_claude_ai`; sessions for which the server supplied no origin fall under `unknown`. Wrapping the Prometheus series in `sum()` gives the total across the fleet. Its name is `claude_code_self_hosted_runner_sessions_started_total`.